A contract-review tool lets a lawyer ask ten or twenty questions about the same long agreement. The developer's first version sends the whole document again with every question, so the same bytes travel to the Claude API over and over.

The Files API on Claude Platform removes that repetition. The application uploads the file once and receives an ID. Each later Messages API request refers to the file by putting that `file_id` in a content block, with no second upload. In the TypeScript SDK, with `uploaded` as the object returned by `client.files.upload`, the block looks like this:

```typescript
{ type: "document", source: { type: "file", file_id: uploaded.id } }
```

The tool can store the ID with the contract's record and reuse it across calls. Reuse saves the upload, but the content used in messages is still billed as input tokens.